`tool_choice` type `any` or `tool`, with `disable_parallel_tool_use: true` added to the same object, makes Claude call exactly one tool in a Claude API response. The flag switches off parallel tool use, the default behavior that lets one response carry several tool calls. For the `any` type the object looks like this:

```json
{"type": "any", "disable_parallel_tool_use": true}
```

Both types need a model that supports forced tool use. Models without forced tool use reject `any` and `tool` with a 400 error.